For months Lena has chained three agents together with her own script, which copies output from the researcher to the fact-checker to the editor. She'd like one agent to hand out the work itself, and she finds two ways of setting that up.

In Claude Managed Agents (beta), orchestration across agents is configured with the optional `multiagent` parameter of `POST /v1/agents`, sent with `anthropic-beta: managed-agents-2026-04-01`. It accepts two types. `coordinator` has the session's primary thread spawn threads from an `agents` roster. `multiagent_20261001` has three separately switched members: `advisor`, `subagents` and `workflows`. Anthropic recommends using `multiagent_20261001` instead of `coordinator`, so that is the one Lena picks.

```json
"multiagent": {
  "type": "multiagent_20261001",
  "subagents": {
    "type": "enabled",
    "predefined_agents": ["RESEARCHER_ID", "FACT_CHECKER_ID", "EDITOR_ID"]
  }
}
```

The capitalized strings stand for the IDs of her saved agents.